**What a 200 with `totalCount` does and doesn't prove in TRES**

Seeing HTTP 200 and a `totalCount` after triggering a TRES Finance export proves one thing: the GraphQL query executed. Two questions stay open. Whether a report row exists has to be checked separately, and whether the file is ready can only be learned by polling the report. The gap exists because TRES builds exports asynchronously in the background, and the tres-report-create skill in the TRES Finance plugin includes separate verification and polling steps for it.